Twenty-one tools, spanning accounts, check-ins, routes, follow-ups and users, appear on the Claude marketplace page of a field sales platform. The alphabetical list begins with `create_account` and ends with `update_route`, and nearly half of the entries, ten in all, concern accounts. The page carrying this list is Badger Maps (Standard), the claude.com listing for Badger Maps, which offers an "Add to Claude" option.